Priya is writing a chat widget for a language-learning site and wants replies to appear bit by bit. Her first version guesses that a reply has finished when nothing arrives for two seconds, and it crashes on occasional messages that carry no text.

Streaming in the Claude Messages API has a defined event order that removes the guessing. A reference answer in the evaluation set of the Claude Cookbook's Retrieval Augmented Generation guide (published July 2, 2024) gave the sequence:

1. A `message_start` event opens the stream.
2. Content blocks follow, each with start, delta and stop events.
3. `message_delta` events come next.
4. A final `message_stop` event ends the stream.

`ping` events may be dispersed throughout, so her handler should accept one at any point. She can treat `message_stop` as the end of the reply and drop the timer.